A solutions architect is puzzled: how can a vendor spot abuse spread over many conversations if it keeps none of them? In Anthropic's Enterprise Frontier Safeguards (EFS), the answer lies in where the data sits. Anthropic's defenses include Claude's classifiers, real-time safeguards that screen individual requests for potential harm. Automated safety monitoring is the second defensive layer, and it looks for patterns of misuse across many requests, because sophisticated attacks generally span multiple queries. Through EFS, Anthropic provides automated safety monitoring without storing any customer data. The monitoring system instead analyzes data stored entirely on infrastructure the customer controls. In the architect's design, the company's own storage holds the inputs and outputs, and the automated system examines them there.